A webhook handler for self-hosted Claude Managed Agents workers (beta) does not need its own code for fetching skills, executing tool calls or reporting results. Its part is to empty the work queue when `session.status_run_started` arrives and pass along each item it has claimed. One SDK method then does the skill download, the tool execution and the posting of results before returning control. That method is `handle_item()` in Python, `handleItem()` in TypeScript, and `HandleItem()` in Go.